**Annotated code: a Python rules table for Claude image uploads on Amazon Bedrock and Google Cloud**

Claude's API receives pictures as `image` content blocks with one of three source types: base64 data embedded in the request, a URL, or a `file_id` from the Files API. Not every platform takes all three, so this application keeps its own table of restrictions. The keys are the application's invention, not API fields.

```python
RESTRICTED = {
    "Amazon Bedrock": {
        "base64_only": True,
        "messages_max_image_mb": 5,
        "managed_agents_vision_listed": True,
    },
    "Amazon Bedrock (bedrock-runtime)": {
        "base64_only": True,
        "messages_max_image_mb": 5,
        "managed_agents_vision_listed": False,
    },
    "Claude Models on Google Cloud (Google managed)": {
        "base64_only": True,
        "managed_agents_vision_listed": False,
    },
}

def must_embed(platform):
    return RESTRICTED.get(platform, {}).get("base64_only", False)
```

**`base64_only`.** These three platforms are the ones that accept base64 sources alone. When `must_embed` returns `True`, the caller encodes the image and places it in the request, even if the image already has a URL or a `file_id`.

**`messages_max_image_mb`.** Both Bedrock offerings cap each image at 5 MB in Messages API requests. The cap is measured on the base64-encoded data, so the comparison belongs after encoding. Passing it does not clear the whole request, because both offerings also have a lower total request size, which this table does not model. The Google-managed offering likewise has a request size limit below the Claude API's.

**`managed_agents_vision_listed`.** This flag is the one difference between the two Bedrock entries. Their Messages API restrictions match, but only Amazon Bedrock lists vision in Claude Managed Agents, again with base64 sources only. Amazon Bedrock (bedrock-runtime) has no such entry.